**I build a mix of things for clients: some plain HTML sites, a couple of Node apps and a lot of WordPress. Which of those can I deploy from Claude Code with the Hostinger Connector plugin?**

All three kinds are covered. Hostinger Connector offers one-prompt deployments for static sites, for Node.js apps (which are built on Hostinger), for full WordPress site imports, and for WordPress plugins and themes. It also deploys static and PHP sites on the Agency Plan. A single request such as "deploy my static site to Hostinger" or "deploy this Next.js app to example.com" is enough for Claude to pick the right tool or deployment skill. Claude can also check build logs through the plugin.